**Browser sign-in for Anthropic's CLI**

To authenticate to the Claude API from a terminal, you can sign in through your browser using Anthropic's `ant` CLI. On the first sign-in you choose a workspace. A developer who is a member of several organizations picks the organization before reaching that workspace choice, while someone with a single organization has no such selection to make. The command that opens the browser and starts this flow is:

```bash
ant auth login
```